**`CLAUDE_CODE_SUBPROCESS_ENV_SCRUB` before v2.1.251**

`CLAUDE_CODE_SUBPROCESS_ENV_SCRUB`, the Claude Code variable that removes credentials from subprocess environments, covered less before v2.1.251. In those versions the scrub removed `ANTHROPIC_API_KEY` and `AWS_SECRET_ACCESS_KEY`. It left `NPM_TOKEN`, `DB_PASSWORD`, and `CLAUDE_CONFIG_DIR` unchanged, and it didn't alter a `DATABASE_URL`, `PIP_INDEX_URL`, or `NPM_CONFIG_REGISTRY` that contained a password.